A consultancy keeps one Workspace per client and has about 300 of them. An engineer's nightly inventory job reports exactly 20 every time, which looks suspiciously round.

Twenty is the default page size. On the Claude API's List Workspaces endpoint, `GET /v1/organizations/workspaces` in the beta organization API, the optional `limit` query parameter sets the number of items returned per page. It defaults to `20` and accepts values from `1` to `1000`.

With roughly 300 Workspaces, a larger page holds them all:

```bash
curl "https://api.anthropic.com/v1/organizations/workspaces?limit=1000" \
    -H 'anthropic-version: 2026-10-21' \
    -H "Authorization: Bearer $ANTHROPIC_API_KEY"
```

Because `1000` is the maximum, the job should still read the response's `has_more` boolean. When it is `true`, more results remain, and the next page is fetched by passing the response's `last_id` as `after_id`.